Some deployments of the Claude Office add-in need the user's Microsoft identity: Bedrock for its STS web identity, a bootstrap endpoint for Bearer auth, or per-user attributes carried as `extn.*` claims. All three rely on an Entra ID token acquired when the add-in starts. Others, like a static gateway config or Vertex with Google OAuth, have no use for it and go without. The manifest switch is `entra_sso=1`, and admin consent must come first or each user meets a Microsoft consent dialog at first open.